**Finding skills nobody uses**

Deciding which Claude Code skills to merge or remove calls for invocation data, and OpenTelemetry provides it. Turn on the logs exporter, then set this variable so that skill names appear as written and not redacted:

```bash
OTEL_LOG_TOOL_DETAILS=1
```

Each invocation then shows up with the skill in `skill.name` and its origin (a nested skill, a command, or Claude itself) in `invocation_trigger`. Both attributes belong to the `skill_activated` event, and comparing it with your skill list reveals the unused ones.